**Rubric misgrading**

Rubric misgrading happens when the criteria used to score a Claude-powered app reward the wrong thing. A rubric can look entirely sensible when read in the abstract and still have this flaw, so rereading the criteria does not detect it. The only way to catch it is to watch what the rubric does: run the grader on a handful of cases and examine the grades next to the outputs that earned them.